# Three slack-gif-creator modules compared

Anthropic's `slack-gif-creator` skill in the `anthropics/skills` repository includes Python utilities for making animated Slack GIFs. Three of its modules divide the work: one helps draw a frame, one shapes motion across frames, and one assembles the file.

| Module | Job | Names |
|---|---|---|
| `core.frame_composer` | Convenience functions for frames | `create_blank_frame`, `create_gradient_background`, `draw_circle`, `draw_text`, `draw_star` |
| `core.easing` | Smooth motion instead of linear | `interpolate` |
| `core.gif_builder` | Assembles frames and optimizes for Slack | `GIFBuilder` |

**Frames.** `create_blank_frame` produces a solid color background, whereas `create_gradient_background` produces a vertical gradient. `draw_circle` handles circles, `draw_text` does simple text rendering, and `draw_star` draws a 5-pointed star. These are drawing helpers; the skill tells Claude not to assume that pre-packaged graphics exist in it, and it also forbids emoji fonts as unreliable across platforms.

**Motion.** An easing is a named curve that controls how a value moves from start to end. `interpolate` takes progress `t`, running from 0.0 to 1.0, and one of seven easings: linear, ease_in, ease_out, ease_in_out, bounce_out, elastic_out or back_out.

```python
from core.easing import interpolate

t = i / (num_frames - 1)
y = interpolate(start=0, end=400, t=t, easing='ease_out')
```

**Assembly.** `GIFBuilder` accepts one PIL Image through `add_frame` or a list of frames through `add_frames`. Its `save()` method takes `num_colors`, `optimize_for_emoji` and `remove_duplicates`.

```python
builder = GIFBuilder(width=128, height=128, fps=10)
builder.add_frame(frame)  # Add PIL Image
builder.add_frames(frames)  # Add list of frames
builder.save('out.gif', num_colors=48, optimize_for_emoji=True, remove_duplicates=True)
```